**My agent is heading the wrong way. How do I cut in?**

*I'm new to Claude Managed Agents. I gave the agent a task, and halfway through I could see it had misunderstood me. Is there a stop button, or is sending chat text all I can do?*

There is a dedicated event for cutting in: `user.interrupt` interrupts the agent while it is running. It is separate from `user.message`, the event that sends a user message to the session, such as a task or a clarification.

Both travel through `POST /v1/sessions/{id}/events`, which the Python SDK exposes as `client.beta.sessions.events.send(session.id, events=[...])`. Choose by intent: use `user.message` when you have something to tell the agent, and `user.interrupt` when it is mid-run and you want to interrupt it.